**When the sandbox uses the device's DNS search domains**

Suppose a proxy auto-configuration (PAC) script names its proxy `proxy-server`, and that bare name doesn't resolve inside the sandbox where Claude Desktop on 3P executes task commands. The lookup then falls back to the DNS search domains set on the device. A name containing a dot receives no such treatment and is resolved exactly as it appears. The fallback is reserved for host names with no dot.